**Eleven values reported by the EFS bucket Terraform**

The Terraform file for a customer-held Amazon S3 bucket under Enterprise Frontier Safeguards (EFS) reports eleven values as outputs:

| Value | Output |
|---|---|
| Version of the file | `TemplateVersion` |
| The bucket | `BucketName` |
| Region of the bucket and key | `BucketRegion` |
| KMS key encrypting the bucket | `KeyArn` |
| Five retained-data role ARNs | `IngestRoleArn`, `ReadRoleArn`, `MaintenanceRoleArn`, `MediaErasureRoleArn`, `VerifyRoleArn` |
| Transcripts and review role ARNs | `TranscriptsRoleArn`, `ReviewRoleArn` |

This list reflects the review-only copy, and the customer runs only the file that the **Connect storage** dialog box provides.